**We have three MCP servers behind one Claude Enterprise tunnel. I planned to register the tunnel's domain once and be done. Will that cover them?**

It won't. Each MCP server needs one custom connector of its own, so three servers mean three connectors. The bare domain isn't the address either. A connector's URL joins the route name, the tunnel domain and the server's path:

```
https://docs.abc123.tunnel.anthropic.com/mcp
```

Here `docs` is the route name, `abc123.tunnel.anthropic.com` is the tunnel domain, and `/mcp` is the server's path. Take your own tunnel domain from the tunnel's page in claude.ai, then build one URL per server from that server's route name and path. An Owner adds each one under **Organization settings > Connectors**.